Before acting on a Claude API reply, code usually needs to learn why the model quit generating. Was the answer complete (`end_turn`), cut off by the token cap (`max_tokens`), or halted by a custom sequence (`stop_sequence`)? Is a tool call requested (`tool_use`), or is the turn paused and resumable (`pause_turn`)? Did Claude decline for safety reasons (`refusal`), or did the output fail to fit the supplied schema (`schema_enforcement_failed`)? One response field answers with one of these seven strings: `stop_reason`.

```python
print(response.stop_reason)  # Python SDK
```